**Which settings levels carry an identifier for a Claude Tag channel**

Four of the six settings levels that can supply a Claude Tag Slack channel's `model` or `reply_mode` come with an identifier: `slack_channel`, `slack_parent_channel`, `slack_workspace` and `slack_grid_channel`. The remaining two have nothing inside them to read. In the Anthropic Terraform provider's `anthropic_beta_claude_tag_slack_channel` data source, those empty levels under `sources.model` and `sources.reply_mode` are `default` and `slack_default`.

```
sources.model.slack_channel.slack_channel_id
sources.model.slack_parent_channel.slack_channel_id
sources.model.slack_workspace.slack_workspace_id
sources.model.slack_grid_channel.slack.channel_id
sources.model.default
sources.model.slack_default
```